**What separates a good Agent Skill from a mediocre one?**

*I'm about to write my first Skill for Claude. Before I get into details, what qualities should I aim for overall?*

Aim for three: concise, well-structured, and tested with real usage. An Agent Skill is built around a `SKILL.md` file that holds instructions for Claude, plus a name and description, and it can include further files that Claude opens when needed. Those three qualities serve two goals. Claude has to discover the Skill, and Claude then has to use it effectively.

In practice, cut explanations Claude already has, pay attention to how the material is organized, and try the Skill on real tasks. A Skill that reads well on paper but has never been exercised is missing one of the three qualities.